A finance partner notices that the bill for code security checks climbs every month as engineers ship more, and she asks whether something is misconfigured. Rising cost is what Anthropic Deputy CISO Jason Clinton says to expect. In his July 21, 2026 article "How Anthropic secures its AI-native software development lifecycle," he noted that most scanning approaches, whether agentic or deterministic, are consumption based. Costs increase as code throughput increases, so each team needs to decide what level of coverage is appropriate for it.

Anthropic's own position is to accept that these costs will grow as its code velocity increases, while anticipating that unit cost will fall. Clinton's reasoning was that models today are much better at coding than all models from a few years ago, and Anthropic anticipates that this pattern will continue.